The preserved-thinking history-editing check in the Claude API applies to Claude Sonnet 5.5 thinking blocks. It returns a 400 about an invalid `signature` in a `thinking` block when the system prompt, tool list or an earlier message changed after that block was produced. The field `thinking.block_binding.prefix_mismatch_behavior`, available under beta `thinking-binding-controls-2026-08-01`, controls the outcome. With it unset, a Claude Sonnet 5.5 request that fails the check might or might not get the 400. The model accepts `block_binding` only with thinking on.

```json
{
  "model": "claude-sonnet-5-5",
  "thinking": {"block_binding": {"prefix_mismatch_behavior": "drop_block"}}
}
```

This fragment shows only the binding field of `thinking`.